Barred for a fixed period from the Claude Code Action community after weeks of hostile comments, a consultant asked himself whether he could privately email the leaders who made the decision and argue with them.

He is under a Temporary Ban, level 3 of four in the Code of Conduct of Anthropic's anthropics/claude-code-action repository. This level applies to a serious violation of community standards, including sustained inappropriate behavior. For a specified period of time, the person is banned from any sort of interaction or public communication with the community. No public or private interaction with the people involved is allowed during that period, and the code counts unsolicited interaction with those enforcing it as part of what is barred. His uninvited email would therefore violate the terms, which may lead to a permanent ban.